A customer support director keeps posting the same reminder for her agents: use this Claude model, and don't turn the effort all the way up for routine replies. New hires miss the message, and old hands forget it.

On the Claude Enterprise plan, the Models tab of a custom role turns the reminder into a setting. An administrator opens the support team's role in Organization settings > Roles and selects which models the role can use. Three further choices are optional: a maximum effort level for each model, a default model for the role, and a default effort level for the role.

For the agents, the administrator selects the approved models, caps effort per model, picks the preferred default model and default effort level, and clicks "Save role." The role governs only members whose role is set to "Custom."